Claude Code telemetry may require a clean Claude Code installation if hanging occurs, according to a note in the Claude Code ROI guide in the anthropics/claude-code-monitoring-guide repository. The guide turns telemetry on with an environment variable:

```bash
export CLAUDE_CODE_ENABLE_TELEMETRY=1
```

For common issues, it sends readers to `troubleshooting.md` in the same repository or to the official Claude Code troubleshooting docs at https://docs.anthropic.com/en/docs/claude-code/troubleshooting.